**Q: First time writing the YAML header of a `SKILL.md` for a custom Agent Skill. What's allowed in there? My draft is `name: anthropic_Sales Helper` with a blank description.**

Both fields need changes before you upload to the Claude API. The `name` may contain only lowercase letters, numbers and hyphens, can run to 64 characters, and can't use the reserved words `anthropic` or `claude`. Your draft has a capital letter, an underscore, a space and a reserved word. The `description` can't be empty and tops out at 1,024 characters. Neither field may contain XML tags.

These values pass:

```yaml
name: sales-helper
description: Summarizes monthly sales data and formats the result as a report.
```

Claude receives the name and description as the Skill's metadata in the system prompt.